# Runbook: bringing up a self-hosted agent worker on Claude Platform on AWS

Use this runbook when a Claude Managed Agents session on Claude Platform on AWS will run on a self-hosted environment. Self-hosted sandboxes are available on the platform, alongside agents, environments, sessions, scheduled deployments, credential vaults, memory stores, webhooks and multiagent orchestration.

**Step 1: Give the worker an AWS credential.** The worker authenticates either with AWS IAM, by signing requests with SigV4, or with an API key generated in the AWS Console. Do not generate an environment key in the Claude Console, because those keys fail against the Claude Platform on AWS endpoint. OAuth is not an alternative, as the platform supports only SigV4 and API keys.

**Step 2: Remove memory stores from the session.** A session on a self-hosted environment cannot attach one, and creation is rejected if one is included. If the agent depends on a memory store, run the session on a cloud environment, where stores attach normally. First-party Claude Managed Agents permits them on both environment types, so check any configuration copied from there.

**Step 3: Confirm that MCP servers are public.** MCP tunnels are not currently available, and only MCP servers exposed over the public internet are supported.

**Step 4: Plan for the 6-hour limit.** A session may work autonomously, with no user events, for up to 6 hours. Beyond that point it requires reauthentication before continuing. Send any user-role event to the session to reauthenticate it. This requirement is one of the differences from first-party Claude Managed Agents.